**Q: Any way to see which engine LlamaIndex's router chose, and why? I'm using Claude and it feels like a black box.**

Turn on INFO logging to standard output, as the Claude Cookbook RouterQueryEngine notebook (March 1, 2024) does in Python:

```python
import logging
import sys

logger = logging.getLogger()
logger.setLevel(logging.INFO)
logger.handlers = []
handler = logging.StreamHandler(sys.stdout)
handler.setLevel(logging.INFO)
logger.addHandler(handler)
```

With this on the root logger, each `RouterQueryEngine` query prints a line starting "Selecting query engine N", where N is the chosen tool's number, followed by the reason for the choice. HTTP requests appear too. For each of the notebook's two test queries, the logs show one POST to `https://api.anthropic.com/v1/messages` before the selection line and another after it.